`allowedEgressHosts` accepted new entry forms for third-party (3P) deployments starting with Claude Desktop v20.3155.1 (2026-12-24). The first entry below lets chats and tasks open public pages. The second lets commands reach GitHub, npm, and similar hosts.

```json
{"host":"*","tools":["WebFetch"]}
```

```json
{"host":"$packageManagers","surfaces":["claude","code"]}
```

If the list contains no plain host, the entry `"none.invalid"` keeps the rest closed. Administrators should update all devices before using these forms.